`ANTHROPIC_FOUNDRY_AUTH_TOKEN` supplies a bearer token for Claude Code on Microsoft Foundry. Claude Code sends its value on every request as the `Authorization: Bearer` header. The value must be a token that Microsoft Entra ID issued for your resource. Use it when another process, such as a host application or a sign-in script, has already obtained an access token for you.

```bash
export ANTHROPIC_FOUNDRY_AUTH_TOKEN=your-entra-access-token
```